Most of the tooling behind a shipping-container booking portal is written in Go, and its developers are used to compiling their utilities with the Go toolchain. One of them is adding a Claude API feature that reads customer booking emails, and she wants Anthropic's shell tool built the same way as everything else on her machine.

The Anthropic CLI, `ant`, which offers a subcommand for each Claude API resource, can be installed from source. The build requires Go 1.26.11 or newer, so she confirms her toolchain meets that minimum first and upgrades it if it is older. Then she runs:

```sh
go install github.com/anthropics/anthropic-cli/v2/cmd/ant@latest
```

The path includes `/v2/` between `anthropic-cli` and `cmd/ant`, and it ends in `@latest`.